**I built my own tool loop to learn how thinking blocks flow, and now I'd rather not maintain it. Is there something ready-made?**

Yes, the tool runner. It runs the same tool-call loop for you on the Claude API. The hand-written version you know does a fixed set of jobs: send a request, add Claude's response to the history whole with its thinking blocks, run each requested tool, return the `tool_result` blocks, and repeat while the stop reason is `tool_use`. The tool runner is the alternative to coding that cycle yourself.

If you keep your own loop instead, it needs extra work before production: handle stop reasons other than `tool_use`, such as `max_tokens`, and cap the number of requests in a turn.